**Q: My remote MCP server's connection is flaky and Claude Code keeps reconnecting to it by itself. I don't have tool search on. Am I paying for a cache rebuild every time it blips?**

Not every time. With tools loaded upfront instead of deferred by tool search, an automatic reconnect of a remote server leaves its tool definitions as they were, so the prompt cache is kept.

There is one exception. A request that goes out while the server is reconnecting can add a tool named `WaitForMcpServers`, provided the conversation hasn't listed it yet. Adding it changes the tool set and invalidates the cache once. After that the tool stays listed until the conversation ends, so later reconnects don't add it again.